Elena has learned that the saved logins of her containerized MCP testing tool sit unencrypted on a Docker volume. She plans to make up a passphrase and drop it into her project folder next to the launch script, which is under version control.

The MCP Inspector can encrypt its secrets file, `secrets.json`, with a key, but that folder is the wrong home for it. The key belongs in a file that only Elena can read, located outside the volume, outside the volume's backups and outside any repository. These commands generate it:

```bash
mkdir -p ~/.config/mcp-inspector
(umask 077 && openssl rand -base64 32 > ~/.config/mcp-inspector/secret-key)
```

She then hands the file to the container with `MCP_INSPECTOR_SECRET_KEY_FILE`. Encryption lowers the exposure without removing it: secrets on disk still carry moderate risk.